A cardiology fellow is designing a trial to show that a new treatment is no worse than the standard one, and she is unsure how to phrase what the statistics will test. Anthropic's clinical-trial-protocol skill handles this in protocol Section 9.1 (Statistical Hypotheses). For the primary endpoint, Claude states a null hypothesis (H0), typically that there is no difference between intervention and control, and an alternative hypothesis (Ha or H1).

The alternative depends on the design. A superiority trial typically says there is a difference between the two groups, while a non-inferiority trial like hers says the intervention is non-inferior to control. Testing is typically two-sided for superiority and one-sided for non-inferiority. The alpha level is 0.05 for two-sided testing or 0.025 for one-sided testing.